**Worked example: a four-slide results deck with Claude's PowerPoint Skill**

Acme Corporation needs an executive summary of Q4 2024. Claude's PowerPoint Skill (`pptx`) fits, since it produces professional multi-slide decks with charts and formatted text for board meetings or investor updates. This example is condensed from the Claude Cookbook notebook "Claude Skills for financial applications" (October 15, 2025), which runs `claude-sonnet-5-5` on the beta Messages endpoint with the Anthropic Python SDK 2.0.0 or later.

The arithmetic happens in Python before any prompt is written:

```python
q4_2024_revenue = 14500000
q4_2023_revenue = 12300000
yoy_growth = (q4_2024_revenue - q4_2023_revenue) / q4_2023_revenue * 100
```

An f-string then places the year-over-year (YoY) result in the prompt, where `{yoy_growth:.1f}` renders as 17.9.

```python
executive_ppt_prompt = f"""
Create a 4-slide executive presentation for Q4 2024 financial results:
Slide 1 - Title: "Q4 2024 Financial Results"
Slide 2 - Title: "Q4 2024 Performance Highlights"
- Create a two-column layout:
  Left side: Revenue: $14.5M (+{yoy_growth:.1f}% YoY)
  Right side - Column chart showing quarterly revenue:
  Q1 2024: $12.5M, Q2 2024: $13.2M, Q3 2024: $13.8M, Q4 2024: $14.5M
Slide 3 - Title: "Margin Expansion & Profitability"
- Line chart of net margin % by quarter: 11.4%, 11.8%, 12.4%, 13.0%
- Bullet: Consistent margin expansion throughout 2024
Slide 4 - Title: "Key Takeaways & Outlook"
- Bullet: Record Q4 revenue of $14.5M
Use professional corporate design:
- Dark blue (#003366) for headers
- Clean, modern layout
"""
```

The prompt opens with the slide count and proceeds slide by slide. Every slide has a title, and the prompt supplies layout, chart type, data values and bullet text where they apply. Design instructions come last. The request carries the skill list `[{"type": "anthropic", "skill_id": "pptx", "version": "latest"}]`.

Expect 1-2 minutes for the four-slide deck, about the same as the notebook's estimate for a simple two-sheet Excel dashboard.